**How far Claude's view of a Steadybit tenant extends**

A user's teams, those teams' environments and the actions those teams are permitted to run mark the boundary of what Claude can reach in Steadybit, the reliability and chaos engineering platform. The boundary exists because access follows the user's own permissions. That is how the Steadybit connector in the Claude marketplace is described: it operates as the user and stays within that person's scope.